An upload that finishes without an error can look like confirmation that a certificate authority (CA) is correct. For a Claude Enterprise MCP tunnel, success at that step doesn't prove that every CA requirement is satisfied. The additional step is to check any server certificate that the CA issued for the tunnel. When you supply your own certificates, Anthropic sets requirements for both the CA and the server certificate.